`setup.skip: true` belongs in your chart values after the first Argo CD sync of a Claude Enterprise MCP tunnel stack that uses your own certificate authority (CA). Set it, then sync again. The setup component has no way to check your CA or domain against the tunnel. If it runs after the CA's Secret or `tunnel.domain` has changed, running pods can receive a certificate that the tunnel doesn't trust.

```yaml
setup:
  skip: true
```